**Q: Our staff's Macs show a little Claude message box over other apps, and it offers files and screenshots from those apps. Can an admin switch that off? And can we stop the app from keeping laptops awake?**

Yes to both. That box is Quick Entry in Claude Desktop, the message box that opens over other apps on Mac. Claude for Government release 2026.12.04.1 added three settings under **Config > Product availability**, all on by default:

- **Keep awake**: turn it off to stop Claude Desktop 2.7032.0 or later from keeping computers awake.
- **Sharing files open in other apps**: turn it off to stop Quick Entry from offering other apps' files (3.6556.1 or later).
- **Screenshots of the screen and other apps**: turn it off to stop Quick Entry from offering screenshots (3.6556.1 or later).